Reads come first, then 1-hour writes, then 5-minute writes: a Claude API request using both prompt cache lifetimes is charged in that sequence. Reads run to the last cache hit (zero tokens if nothing hits), though a hit on a 5-minute entry is disregarded if a later 1-hour `cache_control` block is a miss. The 1-hour writes continue to the last 1-hour block beyond that point, and are empty if none exists. The 5-minute writes end at the final `cache_control` block. These three boundaries are the billing positions `A`, `B` and `C`.